An office manager at a youth arts charity has opened Claude for the first time and is staring at an empty message box. He has plenty of work waiting but no idea what to ask first.

One good opening move appears in "Claude for nonprofits in action: getting started," a Claude Academy tutorial. Its main character is also a newcomer: an operations lead who is new to Claude. Her first request is for Claude to learn where her organization keeps everything. The office manager can begin the same way, with a message such as "Please learn where our charity keeps everything." The tutorial shows why this request comes first. Claude ends up with a map of the organization's tools saved to memory, and when the operations lead needs a grant report weeks later, Claude already knows which tools to go to.